The MT Newswires MCP server is the component behind the MT Newswires plugin in the Claude marketplace. According to the listing, it delivers financial news in real time and with low latency. Its stated coverage spans five areas: equities, fixed income, commodities, FX (foreign exchange) and macroeconomics. These claims about speed and coverage come from the marketplace listing itself.